**Output of plan-zoom-product**

The `plan-zoom-product` skill, which belongs to the partner-built Zoom plugin for Claude and picks a Zoom surface for a use case, defines an output with five parts:

- Recommended Zoom surface
- Supporting components required
- Key tradeoffs and constraints
- Suggested implementation sequence
- Relevant skill links for the next step

A surface here means one of the Zoom building options that the skill chooses between, for example the REST API, Video SDK or Contact Center.